A code review request comes back from the Claude API with comments about the wrong function, and the thinking blocks hold a signature but no text. Many models default to the `"omitted"` display, which produces blocks like that. To find the misreading, repeat the request and ask for a readable summary of the reasoning by setting `display` to `"summarized"` in `thinking`. Then read the summary for the step where Claude took the prompt the wrong way. An empty block remains possible on Claude Opus 5.6 and Claude Sonnet 5.6 even with that setting.